**Q: Same base URL in the Enterprise Admin Console and in our machines' managed settings. Claude Code still doesn't use the console connection. Why?**

Look for two other variables in the computer's managed settings. When those settings contain the same address as the base URL on the console's **Connection** page, they must not also set `ANTHROPIC_CUSTOM_HEADERS` or `CLAUDE_CODE_SKIP_BEDROCK_AUTH`. On a provider other than Bedrock, the matching variable for that provider causes the same problem. As long as they remain beside the matching address, Claude Code in the terminal doesn't use your console connection. Remove them from the managed settings on the affected computers.